**`UserMessageParam`**

`UserMessageParam` represents a user message in the Anthropic SDK for C#. It can be constructed from a string, as in `new UserMessageParam("Hello, Claude")`. The instance goes into the `Messages` list of `MessageCreateParams`, the object that describes a request to the Claude API.

```csharp
MessageCreateParams parameters = new()
{
    MaxTokens = 1024,
    Messages = [new UserMessageParam("Hello, Claude")],
    Model = Model.ClaudeOpus5_6,
};
```